`cli-wrapper.cjs` is a launcher in the `@anthropic-ai/claude-code` npm package for environments where Claude Code's postinstall step can't run at all. It locates the downloaded platform package, which holds the native binary, and launches it:

```bash
node node_modules/@anthropic-ai/claude-code/cli-wrapper.cjs
```

The cost is one extra Node process on each start. Output reading `Could not find native binary package` means the platform package was never downloaded. In that case, fix the disabled optional dependencies first, for example by removing `--omit=optional` and reinstalling.